`input_schema` is the field of a custom tool definition in the Claude API that describes the tool's arguments. It sets `"type": "object"`, lists each argument under `properties` with its own `type` and `description`, and names the mandatory arguments in `required`. For a `get_weather` tool, the Python definition of this field reads:

```python
"input_schema": {
    "type": "object",
    "properties": {
        "location": {
            "type": "string",
            "description": "City and state, e.g. San Francisco, CA",
        }
    },
    "required": ["location"],
},
```